**Q: Is one dependency enough for Claude on Agent Platform in Java? I only added `anthropic-java-vertex` to Gradle. Same question for Go, which I'm trying next.**

**A:** Both languages take two. For Claude Models on Google Cloud (Google managed), Java needs `anthropic-java` alongside `anthropic-java-vertex`. In Gradle:

```kotlin
implementation("com.anthropic:anthropic-java:3.27.0")
implementation("com.anthropic:anthropic-java-vertex:3.27.0")
```

Maven users declare the same pair: group ID `com.anthropic`, artifact IDs `anthropic-java` and `anthropic-java-vertex`, each at version `3.27.0`.

When you get to Go, run both of these:

```bash
go get github.com/anthropics/anthropic-sdk-go/v2
go get github.com/anthropics/anthropic-sdk-go/v2/vertex
```

With the dependencies installed, Java reaches the service through `VertexBackend`, and Go does so through `vertex.WithGoogleAuth()`.